**Incremental replication of Linear data**

Anyone replicating Linear data incrementally works with Linear's sync APIs, and GraphQL mutations supply a value for use with them. That value is `lastSyncId`, part of the `{ success, lastSyncId, <object> }` result that a mutation returns. For one-off calls it can be ignored, as the Linear reference in the `linear-api` skill of Anthropic's claude-tag-plugins repository notes.